**Q: I'm a clinic student trying Claude for Law School Clinics for the first time. What's the difference between the drafting command and the memo command?**

In Anthropic's plugin, `/draft [doc]` produces a jurisdiction-aware first draft of a document, such as an asylum application, an eviction answer, a protective order or a demand letter. It doesn't produce final work product. `/memo` is for case analysis. It lays out a scaffold in IRAC form (issue, rule, application, conclusion) and flags research gaps, but it doesn't write the analysis. The scaffold uses markers such as `[STUDENT ANALYSIS: ...]` and `[STUDENT CONCLUSION: ...]`, where the application and conclusion are left blank by design for the student to fill in.